**Is a higher number good or bad?**

A score of 0.4 means little until the reader knows what was measured and whether up or down is the improvement. Custom eval and hillclimb pages in the `claude-api` skill's workflow answer both questions before anything else, together with a single plain sentence about the page's content, the time it was built, and whichever of the flow, grader, model and cases x reps count already exist. All of this sits at the top of the page, ahead of the material it describes.